History that gets changed between calls is a source of 400 errors on Claude Sonnet 5.6. Consider an agent loop on the Messages API that shortens a message from several turns ago and then sends the conversation again, with the model's thinking blocks still in place after that message. The edit sits ahead of those blocks, so the call can be rejected. The requirement covering this case concerns earlier turns: when thinking blocks go back to the model, everything preceding them stays unchanged.